A boutique hotel manager who also keeps the books wants to be sure that any cost or margin figure in her growth report is taken from her accounting data the right way.

The growth-pulse skill in Anthropic's Small Business plugin lists a rule for this among the things not to do. Claude is told not to read expenses or margin from the QuickBooks P&L summary, meaning the summary of the profit and loss report. It is to total the rows instead. The skill cites Trap 2 in the plugin's shared file `../../shared/quickbooks-report-traps.md` for this rule. Any expense or margin number for the hotel is therefore meant to come from adding up the report's rows rather than from its summary.